**Shallow and Demanding Questions Compared: mcp-builder Evaluation Standards**

The MCP Server Evaluation Guide, part of the mcp-builder skill in Anthropic's anthropics/skills repository, sets standards for questions that test how well an LLM can use an MCP server's tools. Four contrasts show what it accepts and what falls short.

| Aspect | Falls short | Meets the guide |
|---|---|---|
| Wording | The question contains specific keywords from the target content. | The question uses synonyms, related concepts or paraphrases. |
| Path to the answer | A straightforward keyword search solves it. | The LLM needs multiple searches, analyzes related items, extracts context and then derives the answer. |
| Depth | Little exploration is needed. | Sub-questions and sequential tool calls build on earlier findings. |
| Understanding | Surface-level knowledge is enough. | Deep understanding is required. |

On depth, the guide says questions must require deep exploration and must be difficult. It suggests considering multi-hop questions, in which each step benefits from information found earlier. A question may need paging through multiple pages of results, or querying old data, 1-2 years out of date, to find niche information.

Two formats are offered for testing understanding. A complex idea may be posed as a True/False question that requires evidence, or as a multiple-choice question in which the LLM must search different hypotheses.

Ambiguity is treated as a further source of difficulty. The guide says to include questions that may be ambiguous or that require difficult decisions about which tools to call, forcing the LLM to potentially make mistakes or misinterpret. One condition applies: despite the ambiguity, there must still be a single verifiable answer.